Curators at a regional museum order a small website for each new exhibition from an in-house generator running Claude Sonnet 5. They have opinions about color and type but see nothing until the site is finished, and the fossil show ended up resembling the textile show.

Having the model propose options before building addresses both complaints, because it breaks Claude Sonnet 5's default visual style and gives the user control. The developer adds this prompt:

```text
Before building, propose 4 distinct visual directions tailored to this brief (each as: bg hex / accent hex / typeface, plus a one-line rationale). Ask the user to pick one, then implement only that direction.
```

Each of the 4 proposals lists a background color and an accent color as hex codes, a typeface, and a single line of reasoning. The curator chooses, and the prompt limits implementation to the chosen direction.